The Inspector V2 Working Group (WG) of the Model Context Protocol (MCP) community has four related groups. It coordinates with the SDK WG because Inspector Core, its shared-code architecture, consumes the TypeScript SDK, so SDK V2 adoption needs coordination. It shares client/app ergonomics and inspection workflows with the MCP Apps WG. The Authorization IG relates through the authentication flows Inspector exercises when connecting to protected servers, and the Registry WG through the discovery and metadata surfaces Inspector presents to users.